Lists in the Claude Tag API, which is in beta and open to Claude Enterprise organizations only, skip three kinds of object. The first is any Bundle that Claude Tag manages. A Bundle is a named set of access such as connectors and repositories. The second is any Slack channel that isn't set up, and the third is any Slack Enterprise Grid workspace that isn't set up. The omissions are part of how the lists work, so fetching further pages won't reveal these objects.